**I've been asked to roll out Enterprise Frontier Safeguards on Claude Platform. Where do I do that, and what's the order of work?**

You set up Enterprise Frontier Safeguards (EFS, in beta) in the Claude Console. The work has five parts:

1. Get access.
2. Add cloud resources, meaning your storage buckets and encryption keys.
3. Turn on EFS for a workspace.
4. Set a policy for new workspaces, if you want one. This part is optional.
5. Check your setup.

Do your planning before the first part, because some choices can't be undone afterward. Attaching a customer-managed key, for example, is permanent. Start the plan by deciding which workspaces should use EFS.